**Vault Agent already runs next to our services and writes a token to disk. Can self-hosted Claude Managed Agents just use that?**

Yes, that is what `secret_store.token_file` is for. With `secret_store.type: hashicorp_vault`, set it to the path of the token file. Keeping the token in that file current is the job of another process, which in your case is Vault Agent.

The server logs in to HashiCorp Vault by exactly one method, so leave the other two unset. They are:

- `kubernetes`, which requires `secret_store.kubernetes.role`, the Vault role that the server logs in as.
- `approle`, which requires `secret_store.approle.role_id` and `secret_store.approle.secret_id_file`, the path of a file with the role's `secret_id`.

Whichever method you pick, `secret_store.address` and a `secret_store.prefix` ending in `/` are also required.